Writers using an interactive fiction tool complain that stories they began yesterday no longer respond. Overnight, the agent server behind it was rolled back from a newer release to 0.16.x.

In self-hosted Claude Managed Agents, releases 0.16.x and earlier can't always continue a session that the new release served, so start a new session. The error on the old session tells you whether it can come back:

- `model_request_failed_error` on every turn means the session can continue after your next upgrade. Its text is `The block is bound to a different conversation` on the Claude API, and `the model request failed with status 400` on other providers.
- `unknown_error` means the session has ended and can't continue.

The tool's developer can keep the first group of stories for after the upgrade and treat the second group as closed.